About 30 frames per second is the display rate that the Zoom plugin's WPF example for the Zoom Video SDK, in Anthropic's knowledge-work-plugins GitHub repository, aims for. Frames arriving too soon after the previous update are skipped by an early return from the `OnPreviewVideoReceived` handler:

```csharp
if (DateTime.Now - _lastPreviewVideoUpdate < _videoUpdateInterval) return;
```

A frame that passes this test causes the timestamp to be set to `DateTime.Now` before it is shown. The timestamp field is `_lastPreviewVideoUpdate`, and the interval it is compared against is `_videoUpdateInterval`.